# Decision guide: options for `mcpdo connect`

The experimental `mcpdo` client, part of the `@modelcontextprotocol/inspector` package, opens a connection to an MCP server once and reuses it across commands. Three choices are made when connecting.

**Which protocol era?** `mcpdo` negotiates the same protocol eras as the other MCP Inspector clients. Pass `--era legacy`, `--era auto` or `--era modern` when a catalog entry's `protocolEra` should be overridden. For an ad-hoc target, such as a URL, the flag is the only way to set the era.

```bash
mcpdo connect https://example.com/mcp --era modern
```

To check the outcome, run `mcpdo connections/list`, which marks every connection `[legacy]` or `[modern]`. For detail, `mcpdo connections/show <name>` reports the negotiated version, the server info and capabilities, and, if the server was probed, the list of supported versions.

**May the server ask questions?** Elicitation is a server's mid-call question, in form mode or URL mode. The `--elicit` flag controls what `mcpdo` advertises.

| Goal | Flag |
| - | - |
| No questions at all | `--elicit off` |
| URL mode only | `--elicit url` |
| Form mode only | `--elicit form` |
| Both modes (the default) | `--elicit both` |

**Is a stdio server fully trusted?** If it is not, make the stdio command a container:

```bash
mcpdo connect @sandboxed -- docker run -i --rm --network none -v "$PWD:/work:ro" <server-image>
```

Change the network and mount flags to match what the server needs. The `@sandboxed` argument supplies the connection name, and leaving it out produces a connection named `docker`.